The enterprise admin guide on Claude Academy describes how an organization rolls out the Claude Enterprise plan. It divides the rollout into four phases, listed in this order: technical setup, launch, enablement, and scaling adoption. The guide is the first item under "Start here" on Claude Academy's "Set up and govern Claude" page, which holds resources for admins who deploy Claude across their organization.